**We brought our own CA for the Claude Enterprise MCP tunnel and Argo CD synced cleanly. I assume future syncs are harmless as is?**

That assumption is risky with the **Your own CA** option, because one more step remains. After the first sync, set `setup.skip: true` in the values under `helm.valuesObject`, and sync a second time.

If you leave that value out, the setup component's later runs on Argo CD can hand your running pods a certificate that the tunnel doesn't trust. A clean first sync doesn't protect you from that.

After the second sync, wait for the pods to be Ready; at that point the deployment is finished and you can move on.